Small computed cases can hint at the shape of an optimal construction. After brute-forcing n from 2 to 8, compare two fits to the resulting sequence: the linear `an + b` and the form `an + b√n + c`. A better fit from the second signals blocks of size √n, and the search should turn to a family with parameter k where two competing costs balance at k=√n, as with k things of size n/k each. That guidance comes from the "Construction Patterns" reference of the math-olympiad skill in the GitHub repository anthropics/claude-plugins-official.